Filling a role involves documents and applicants, and Claude's Small Business plugin has a skill for each. The posting, an interview guide that is structured and includes a scoring rubric, and a template for the offer letter can be written with no tools connected (Docusign, Gmail and Google Drive are optional); that skill is job-post-builder. Ranking candidates by the role's requirements, drafting replies to them and scheduling interviews falls to hiring-screener. The plugin requires a Pro, Max, Ultra, Team or Enterprise plan.